**Design review: grading plan for a support assistant's eval**

The app under review uses the Claude API to decide whether a customer message needs escalation and to draft a reply. The proposed eval grades both parts with string checks and reports a single overall accuracy figure. The product has a firm requirement that it must answer in under 10 s.

**Comment 1: the escalation check is fine.** An eval has to convert each output into a score or a pass/fail, using a method suited to the output's shape. The escalation decision is a label from a closed set, a constrained output space, so an exact match works. It is also the least expensive method that truly measures the answer.

**Comment 2: replace the substring check on replies.** The drafted reply is open-ended prose, and the team cares whether it is helpful. The plan justifies substring matching by noting that it is free. Price should settle the choice only among methods that measure the property, and helpfulness requires judgment. Use a judge for this part.

**Comment 3: split the accuracy number.** A new prompt could top the old one on accuracy while having swapped recall for precision or moved the false-positive rate, and one figure would not reveal it. Put each confusion-matrix metric (precision, recall, specificity, false-positive rate) in a separate report column so the team can choose which side of the tradeoff it values.

**Comment 4: account for the time limit.** Side-channel metrics, the per-case measurements logged beside quality, should be picked according to the product's needs, and hard ceilings should be named before grading is built. The plan omits the 10 s ceiling. State it and track latency.